Two teams at an insurance software vendor each host a Claude apps gateway on Azure, one on AKS and one on App Service. Both want to reach Microsoft Foundry without storing a key. They can share the same `foundry` upstream, the `gateway.yaml` entry for Microsoft Foundry:

```yaml
upstreams:
  - provider: foundry
    resource: example-foundry
    auth: { use_azure_ad: true }
```

What differs is the Azure preparation. The AKS team uses workload identity: they federate a User-Assigned Managed Identity with the cluster's OIDC issuer and bind it to the gateway's service account. The `use_azure_ad: true` setting then finds it via `WorkloadIdentityCredential`.

The App Service team enables a managed identity, either system-assigned or user-assigned, on the resource, and the same setting picks it up. ACI follows the App Service procedure. Each identity also needs the `Foundry User` or `Cognitive Services User` role on the Microsoft Foundry resource.